**I'd like to build a background timer that keeps a Claude Fable 5.1 conversation cached while the user is away. What are the steps, and what won't it cover?**

Leave the prompt cache marker on its default 5-minute lifetime:

```json
"cache_control": {"type": "ephemeral"}
```

While the conversation is idle, have the timer fire shortly before the entry would expire and re-send the previous request with `max_tokens: 0` and `stream` off. The same recipe applies to Claude Fable 5.2, Claude Mythos 5.2 and Claude Mythos 5.1.

Two kinds of request fall outside it: those using structured outputs (`output_config.format`) and those inside Message Batches. Neither can be reshaped into a `max_tokens: 0` call, so give them the 1-hour TTL instead:

```json
"cache_control": {"type": "ephemeral", "ttl": "1h"}
```